**Can a Claude Code mod call an MCP tool that's marked app-only?**

It can as of Claude Code 2.1.353. That release added an option to `$.mcp.call` for Mods:

```js
{ asApp: true }
```

Passing `{ asApp: true }` lets a mod call MCP tools that are marked app-only. A tool carries that mark through its metadata:

```
_meta.ui.visibility: ["app"]
```

The option doesn't expose these tools to Claude. App-only tools stay hidden from the model, while a mod that uses `$.mcp.call` with the `asApp` option is able to call them.